Some Claude apps gateway denials happen with no user identity available, so their audit records give a reason and a client IP instead. A record that also shows the request path is `auth.denied`; the other kind is `access.denied`. When an `X-Forwarded-For` entry can't be read, `access.denied` includes that entry under the reason `xff_unparseable`. When a connection arrives without a peer address while an `access_control` list is set, the event has no client IP at all and its reason is `client_ip_unknown`.